**If Claude 3 Haiku solved AppFolio's speed problem, what did Claude 3.5 Sonnet add?**

It added better handling of context. According to Anthropic's case study, the team at AppFolio, a real estate software company, found that Claude 3.5 Sonnet's ability to process nuanced context was essential for more complex property management needs. AppFolio also reported a difference in acceptance rate and gave a reason for it: "We're seeing a much higher acceptance rate with Sonnet because the model can be more informed and make more intelligent responses." Claude 3 Haiku remained the model for high-volume cases where speed is critical, and Claude 3.5 Sonnet took on the complex communications.